**Our company works in both low-carbon fuels and carbon removal. My understanding is that Isometric covers both on one platform. Have I got that right?**

Yes, according to Isometric's listing in the Claude marketplace. The listing says that Isometric brings several areas together on a single platform: carbon removal, superpollutant reduction, and low-carbon energy, fuels, and materials. Both of your lines of work are named there. The listing's own sentence reads: "From carbon removal and superpollutant reduction to low-carbon energy, fuels, and materials, Isometric brings them all onto a single platform." That scope is Isometric's description of its own certification platform.